**I assumed fallback would rescue a refused compaction summary on the Claude API by having another model write it. Doesn't it?**

It doesn't. Compaction makes a call that writes a summary, and safeguards cover that call too. If they decline it, `stop_reason` is `refusal`, no summary is produced, and no fallback runs for it.

With threshold compaction, you can recognize the case by a `compaction` block whose `content` is `null`. Since nothing exists to stand in for the conversation, hold on to the original messages. Order your code so that it confirms a summary was actually written before it removes any history.